# How to Gate a Zoom Join or Start Flow with Probe SDK

These steps follow the "Probe SDK Preflight Readiness Gate" use case in the Zoom plugin, a partner-built Claude plugin in Anthropic's knowledge-work-plugins repository. A readiness gate is a checkpoint that decides whether a user may proceed into a meeting or session.

## Steps

1. **Get access to media.** Request media permissions, then enumerate the devices.
2. **Test the chosen hardware.** Run targeted diagnostics on the selected microphone, camera and speaker.
3. **Probe the network.** Run a comprehensive network probe and collect the final report.
4. **Decide.** Apply the readiness policy, whose outcome is `allow`, `warn` or `block`, and present next steps.
5. **Launch conditionally.** Start the meeting or session only when the policy permits it.

The policy sits fourth in this order, so both the device diagnostics and the network probe have finished by the time it is applied. The launch comes last and depends on the policy's outcome.

## Risks to plan for

The use case names three risks that come with this flow:

- The renderer and the report schema can drift across versions.
- Browser support changes over time.
- Cleanup that is left incomplete can cause residual device or network usage.

For further reading, the use case points to two companion documents, the probe-sdk runbook and the probe-sdk troubleshooting page.